For years, Ines has pasted long-lived AWS access keys into pipeline settings and kept a spreadsheet of when to rotate them. Now a team asks the cloud administrator for yet another key so their GitLab jobs can call Claude models, and she wants to stop the habit.

The Amazon Bedrock setup of Claude Code GitLab CI/CD (beta, maintained by GitLab) needs no static keys. GitLab CI jobs assume an IAM role via OIDC, presenting a token that GitLab mints for the job. Ines configures AWS in four steps:

1. Enable Amazon Bedrock and request access to the target Claude models.
2. Create an IAM OIDC provider for GitLab, unless one already exists.
3. Create an IAM role trusted by that provider and restricted to the project and protected refs.
4. Attach least-privilege permissions for the Amazon Bedrock invoke APIs.